At a fast-growing startup, requests for numbers come from every function, which leaves the data team choosing whose request to handle first. Anthropic's November 2026 guide for startups describes a way around that queue, under the heading of self-serve data: connect the company's data to Claude in Slack so that any teammate can pose the question in plain English. The product that the guide describes for this is Claude Tag.